**Is `idle` my signal that every deliverable is ready to fetch?** I assumed a Claude Managed Agents session only goes idle once its files are available.

Not quite. In Managed Agents (beta), the agent saves its output files to `/mnt/session/outputs/` inside the sandbox, and they appear in the Files API list shortly after the agent finishes writing them. That can be a few seconds after the session reaches `idle`, so a list request sent at that moment may miss a file.

Presence in the list is the signal to trust, because a listed file has completed its upload. When a file you expect is absent, wait briefly and list again. Filter by `scope_id` set to the session ID, which needs the `managed-agents-2026-04-01` beta header.